Scores of 14.2 and 14.7 labels out of 20 describe the output quality behind Anthropic's August 2026 comparison of when to break the prompt cache on Claude Sonnet 5. The higher figure belongs to the August 25 sessions, which switched effort and added a tool on the request that triggered compaction, the step that summarizes the conversation. The lower figure was the triage agent's average accuracy in each August 24 arm, whether the edits came mid-session, came right after compaction, or never happened.